**Breaking a conversation deliberately on Claude Opus 5.5**

Start with a saved exchange in which Claude Opus 5.5 produced a thinking block and no system prompt was set. Add one. The block's recorded prefix no longer matches, so it's now invalid. Return the exchange to Claude Opus 5.5, including the beta header `thinking-binding-controls-2026-08-01` and omitting `prefix_mismatch_behavior`. Changing an existing `system` value works as well. This procedure tests which prefix check case the request gets, a 400 error or none, and its answer isn't a promise about other requests.